**`networkPolicy.egress.mcpServers` as the first of two changes**

A forward proxy listed under `networkPolicy.egress.mcpServers` on a running Helm install of a Claude Enterprise MCP tunnel is a temporary entry and the first of two egress policy changes. A second change is still owed, and it removes the pods' direct route to Anthropic. Make that second change only after the check, the tunnel client's `doctor` command, shows that each pod uses the forward proxy.